An audit of Claude API requests might turn up `thinking={"type": "enabled", "budget_tokens": 10000}` in Python calls to `claude-sonnet-4-6` or `claude-opus-4-6`. Those calls are candidates for migration, because on the Messages API both Claude Sonnet 4.6 and Claude Opus 4.6 have this setting marked deprecated. It is extended thinking, the legacy way of fixing a token budget for Claude's reasoning. Keeping it is reasonable only while the code awaits migration to adaptive thinking, where an effort level controls depth and cost.